An export of cloud sessions from a Claude Enterprise organization can hold runs of Cowork scheduled tasks yet lack most runs of Claude Code cloud scheduled tasks. That result is expected. Most runs of the Claude Code kind are left out of the remote session list, the Compliance API listing of sessions that run in Anthropic-managed cloud environments.